**Q: We've run prompt caching on the Claude API for a while and are now adding thinking to our tool-calling agent. Does the reasoning get cached, or only the tool output?**

Both are cached. In a tool loop, thinking blocks (the content blocks that carry Claude's reasoning) are cached together with the tool results that come after them. For example, the `thinking` block that precedes a `get_weather` call is cached with the `tool_result` your code sends back.

Watch the `thinking` setting while a turn is in progress. Changing it between a tool call and its result makes cached messages miss. The API returns no error in that case: it serves the request with thinking off and can strip thinking blocks. Finish the turn first, then change `thinking` for the next one.